Project-level EFS is the intended configuration for a platform, a company that offers Enterprise Frontier Safeguards to the end customers it serves Claude to on Amazon Bedrock. Only the Bedrock projects of eligible end customers should have EFS on. Each end customer is isolated in a project of their own, and the platform makes a separate eligibility attestation for each. Enabling EFS across the AWS account or the AWS Organization defeats that isolation. It can also cause a 400 error on requests that don't name a linked project, meaning one tied to an end customer's user profile.